**The check passed, but the install fails**

Rafael, a freelance web developer, renamed a plugin folder and forgot to update the list that points to it. His pre-release check showed `✔ Validation passed`, yet installing the plugin stops with `Source path does not exist: <path>`.

Both results are expected in a Claude Code plugin marketplace, the catalog defined by `.claude-plugin/marketplace.json`. When an entry's relative `source` points to a directory that doesn't exist, `claude plugin validate` passes. The problem surfaces at `claude plugin install`. In the error, `<path>` is the absolute location Claude Code checked, so Rafael can compare it with the real folder and fix the `source`, writing it from the directory that contains `.claude-plugin/`.

To catch this before clients do, he installs from the marketplace on his own machine:

```bash
claude plugin install my-first-plugin@my-marketplace
```